"If we host it ourselves, does the whole agent move onto our machines?" a platform engineer at a logistics firm asks while sketching an architecture diagram. With Claude Managed Agents, it does not. Managed Agents sets its own security boundary: the agent loop runs on Anthropic's servers, apart from the sandbox where the agent's tool calls execute. In a self-hosted environment, the part the user runs is that sandbox. Her diagram therefore needs two boxes, the loop on Anthropic's side and the sandbox on the firm's hardware. The OpenShell demo in the `anthropics/claude-quickstarts` repository works on the second box. It adds another layer of control to the sandbox with NVIDIA OpenShell, a runtime that confines each session's tools according to a `policy.yaml` file that she writes.